**I'm building a couple of Claude Code plugins on my laptop and would love to try them out for a single session. One is a folder and the other is zipped. Can I load both at once?**

You can, with `--plugin-dir`. It loads a plugin from either a directory or a `.zip` archive, and the plugin stays loaded for that session only. Give each path its own copy of the flag:

```bash
claude --plugin-dir ./my-plugin
claude --plugin-dir A --plugin-dir B.zip
```

The flag can also point at a folder of plugins, in which case Claude Code loads several plugins from that one path.